**Q: Quick check: can the non-admin `whiteboard_project:read` scope in Zoom list projects as well as fetch one?**

It can. The classic OAuth scopes reference in the partner-built Zoom plugin for Claude (anthropics/knowledge-work-plugins repository) associates `whiteboard_project:read` with two APIs, Get a project and List all projects. The admin variant, `whiteboard_project:read:admin`, is associated with the same two APIs and no others.

The scopes are distinguished by whose information they describe. `whiteboard_project:read` is described as "View user's project information", and `whiteboard_project:read:admin` as "View account's project information". Both sit in the Whiteboard group of Zoom's classic scopes.